HIPAA readiness is the organization setting for workloads with protected health information (PHI), and an organization that has it on can't get Enterprise Frontier Safeguards (EFS, beta). PHI workloads therefore go in a separate organization with HIPAA readiness turned on. Turning it on needs a Business Associate Agreement (BAA) with Anthropic. That BAA rules out EFS on two other platforms, but on Claude Models on Google Cloud (Anthropic managed) a BAA alone doesn't keep you from using EFS.